Build Once AI Pages, a Claude marketplace plugin for publishing and hosting web pages from an AI, offers two options after a page has gone online. According to the plugin's listing, the published page can be updated at the same address, or it can be taken down later. An update therefore does not move the page to a new address.